The outreach-composer skill in Anthropic's Small Business plugin rejects merge-field personalization, meaning a template with placeholders swapped in for each recipient:

```
Hi {{first_name}}, I noticed {{company}} is doing great work in the
{{industry}} space.
```

The skill holds that recipients recognize a template instantly. Each message should open with that company's own trigger, a specific fact about it that gives a reason to write, so twelve prospects get twelve different first lines. A prospect with no trigger gets a message that is shorter and honestly cold.